Sub accounts' marketplace app info has a permission of its own among Zoom's classic OAuth scopes, described as "View and manage sub accounts' marketplace app info". Exactly one API is attached to it: Create apps. In the reference bundled with the Zoom plugin in the anthropics/knowledge-work-plugins repository, this scope is named `marketplace_app:master`.